**Q: Can I point Claude Science at WSL Ubuntu through SSH instead of remote control?**

You can. In the Ubuntu terminal of WSL 2 (Windows Subsystem for Linux), install and start the SSH server, then get Ubuntu's address:

```bash
sudo apt install openssh-server bubblewrap
sudo service ssh start
hostname -I
```

In the Claude desktop app (version 18.57950 or later), go to **Science**, select **Add compute** under **Remote compute**, select **Connect over SSH instead** if shown, and add the connection. Enter your Ubuntu username and the address as the SSH host, in the form `username@address`. Select **Trust and connect**, then type your Ubuntu password.

Shell commands over SSH run with no sandbox, and they can change your Windows files as well as those in Ubuntu.